**A one-hour credential that expires on its own**

An engineer writing a teardown checklist for MCP tunnel provisioning might add a step to revoke whatever credential the setup run used. For a programmatic-access Docker Compose install of MCP tunnels on Claude Platform (research preview), that step has no work to do. The credential lasts 1 hour by default and lapses automatically after that. It is a Workload Identity Federation token, the short-lived kind the setup component authenticates with.